**A conversation between two developers about scope on Claude Sonnet 5.6**

**Priya:** My prompt for Claude Sonnet 5.6 says only "Create an analytics dashboard". I assumed it was obvious that I wanted something rich.

**Tomas:** Would it be obvious to someone from another team? Current Claude models are best treated like a brilliant new hire who doesn't know our norms or workflows. Give that line to a colleague with minimal context and ask them to follow it. If they'd be confused, Claude will be.

**Priya:** They'd ask how far to go.

**Tomas:** So answer in the prompt. When you want more than the task strictly requires, ask for it outright, and don't rely on Claude to infer it from a vague request. This wording is more effective:

```text
Create an analytics dashboard. Include as many relevant features and interactions as possible. Go beyond the basics to create a fully-featured implementation.
```

**Priya:** I also need the build done in a fixed order, with nothing skipped.

**Tomas:** Write those instructions as sequential steps, in a numbered list or bullet points. That's the recommendation whenever order or completeness matters. State your output format and constraints specifically too, because current Claude models respond well to clear, explicit instructions.

**Priya:** What if I later want tight edits and nothing extra?

**Tomas:** Open Anthropic's "Prompting Claude Sonnet 5.6" guide, where unrequested changes is one of the topics. It also addresses effort, reducing thinking, research and long agent tasks, computer use, progress updates and reports, system prompt rules, formatting instructions, and safeguard refusals.

**Priya:** Since I'm adding format requirements, the parts on formatting instructions and system prompt rules come next for me.